The `archive` method on `$client->beta->agents` is the PHP SDK call for archiving a Claude Managed Agents agent. Passing the agent's ID is enough. The object it returns includes `archivedAt`, a date-time that records when the agent was archived, and that value can be printed with `format(DateTimeInterface::ATOM)` as in the example below.

```php
$archived = $client->beta->agents->archive($agent->id);
echo "Archived at: {$archived->archivedAt->format(DateTimeInterface::ATOM)}\n";
```